Anthropic validates identity tokens signed by Google through standard OpenID Connect (OIDC) discovery, and no extra Google Cloud configuration is required for it. Google's discovery document is public, which settles how the issuer should be registered when a Google Cloud workload is connected to the Claude API with Workload Identity Federation. The federation issuer needs only a name, Google's issuer URL and a `jwks` object whose `type` is `discovery`, the setting called discovery mode:

```json
{
  "name": "gcp",
  "issuer_url": "https://accounts.google.com",
  "jwks": { "type": "discovery" }
}
```